# How to register the Entra ID application for Claude Desktop gateway sign-in

Claude Desktop can sign users in to an LLM gateway with their Microsoft Entra ID accounts through the browser. That sign-in needs an application registered in your tenant.

1. In the Microsoft Entra admin center (`https://entra.microsoft.com`), go to **Identity > Applications > App registrations** and select **New registration**.
2. Enter a name such as `Claude Desktop gateway`, choose **Accounts in this organizational directory only**, and select **Register**.
3. From the overview page, copy the **Application (client) ID** and the **Directory (tenant) ID**.
4. Open the **Authentication** blade, select **Add a platform**, and choose **Mobile and desktop applications**.
5. Under **Custom redirect URIs**, add exactly this value:

```text
http://127.0.0.1/callback
```

Write `127.0.0.1` rather than `localhost`, and keep the `/callback` path. The platform choice matters as well: Claude Desktop picks a free port at sign-in, and Entra allows any local port only on **Mobile and desktop applications**. You don't need a client secret or any additional API permissions.

Three situations change or extend these steps:

- **GCC High or DoD tenants.** Register the application at `https://entra.microsoft.us`, and use `login.microsoftonline.us` everywhere the rest of the setup shows `login.microsoftonline.com`. These tenants sign in through the system browser, not the OS identity broker.
- **Claude Code in the terminal.** Add a second redirect URI if you manage the gateway configuration from the Enterprise Admin Console and developers also sign in to the gateway from Claude Code in the terminal.
- **A limited audience.** A new registration lets anyone in your tenant sign in. To choose who can, restrict the app to a set of users in Entra, following Microsoft's guide on that topic.